**First step when the agent requests one of your own tools (Ruby)**

Before your Ruby code executes anything on behalf of a Claude Managed Agents (beta) session, find out whether the call is permitted. One possible outcome requires a confirmation ahead of execution. Another forbids execution and also rules out replying, so the client stays silent about that call. These two outcomes are named `ask` and `deny`, and they appear in the `evaluated_permission` field of the `agent.custom_tool_use` event that carries the request. Running the tool first and inspecting the field afterward reverses the required order.